**Returned, omitted or withheld: three treatments of content in a remote session transcript**

The Claude Compliance API retrieves the transcript of a single remote session through `GET /v1/compliance/apps/sessions/remote/{claude_remote_session_id}/messages`, where `claude_remote_session_id` identifies the session. The endpoint, called "Retrieve remote session messages", handles different kinds of session content in three ways.

| Content | Treatment in the transcript |
|---|---|
| User prompts | Returned |
| Assistant responses | Returned |
| Tool calls and results | Returned |
| Thinking blocks | Not included |
| Images | Not included |
| Some notes for the assistant that Claude's apps add to a user's message without showing them to the user | Withheld: the `text` block is returned empty with `added_as_context: true` |
| Other added text | Returned in full |

Omission and withholding differ in what the caller receives. Thinking blocks and images are simply not included in the transcript. A withheld note, by contrast, still has its `text` block in the response. That block is empty, and `added_as_context: true` marks it.

The last two rows of the table both concern added text, yet they get opposite treatment. The withheld group consists of some notes that meet a specific description: they are meant for the assistant, Claude's apps add them to a user's message, and the user is not shown them. Added text outside that withheld group comes back complete.